**From Due Dates to Receipt Dates in the cash-flow-snapshot Skill**

Anthropic's Small Business plugin (`small-business`, in the GitHub repository `anthropics/knowledge-work-plugins`) includes a skill called cash-flow-snapshot. The skill ships with a worked example about a small services business that has QuickBooks and PayPal connected. The customers, invoices and amounts in it are sample data meant for illustration.

The example pulls its inputs from connectors. QuickBooks supplies accounts receivable (AR) aging, the list of customer invoices with amounts, due dates and days outstanding. QuickBooks also supplies fixed costs as recurring accounts payable (AP): payroll, rent and software subscriptions. PayPal settlements supply each customer's historical payment lag, meaning how many days after the due date that customer tends to pay. The lag is recorded as a mean, a standard deviation and a count of payments on record.

The two lag statistics do different jobs. Step 3 uses the mean to adjust inflow dates: an invoice's expected receipt date is its due date plus that customer's historical mean lag. The sample customer Crestwood Inc has a USD 6,000 invoice due May 5 and a mean lag of 12 days, so the adjusted receipt date is May 17.

The standard deviation feeds the forecast's confidence band, the percentage shown with the low and high figures. The example computes `band_pct` as the weighted average standard deviation of payment lag divided by the weighted average mean lag. The band therefore reflects historical payment variance across customers. With the sample data, 3.6 days divided by 12.7 days gives 28.3%, reported as about ±28%.